# Fewer Prompts in Claude Code: Who Decided Instead

Several interruptions disappeared from Claude Code in late July 2026. They disappeared for different reasons, and the comparison below separates them.

**The auto-mode classifier took over some decisions.** In auto mode, a classifier evaluates permission questions. Claude Code 2.1.218 (July 22, 2026) handed it more cases. In plan mode with auto, Bash commands that the static analyzer could not prove read-only stopped producing a prompt, and the classifier judged them. In auto mode, three checks stopped opening permission dialogs and went to the classifier as well: the dangerous-rm check, the background-`&` check and the suspicious-Windows-path check.

**A setting made the answer a fixed denial.** Claude Code 2.1.219 (July 24, 2026) introduced `sandbox.network.strictAllowlist`. With it, a sandboxed command that tried to reach a host missing from the allowlist was denied, and no prompt appeared.

**Some changes stopped needing approval.** Version 2.1.218 also adjusted server-managed settings. Benign feature and cost toggles no longer set off the settings-approval prompt.

| Situation | Version | Result |
|---|---|---|
| Plan mode with auto, Bash command not provably read-only | 2.1.218 | Classifier judged it |
| Auto mode, dangerous-rm, background-`&` or suspicious-Windows-path check | 2.1.218 | Classifier adjudicated it |
| Sandboxed command, non-allowlisted host, `sandbox.network.strictAllowlist` in use | 2.1.219 | Denied without prompting |
| Benign feature or cost toggle in server-managed settings | 2.1.218 | No approval prompt |